An engineering director, Sunil, is asked at a quarterly review how much code his developers wrote and deleted with Claude Code. He wants additions and deletions as separate numbers, since a refactor that removes a lot of code looks very different from new feature work.

The Claude platform's beta organization Analytics API reports this through the `BetaAnalyticsLinesOfCode` object, which covers lines of code added and removed via Claude Code. It has two number fields: `added_count` for lines of code added and `removed_count` for lines of code removed. With illustrative values, it looks like this:

```json
{
  "added_count": 412,
  "removed_count": 158
}
```

Sunil can chart the two fields separately, or subtract `removed_count` from `added_count` himself if he wants a net figure.